Amazon Bedrock became a platform for Claude Managed Agents on December 1, 2026, when the offering launched there as a beta. Three responsibilities sit with AWS in this arrangement. AWS operates the service, AWS bills the customer's usage, and AWS IAM is the system that controls access. A developer who adopts Claude Managed Agents on Bedrock should therefore look to AWS for charges and for access control.